A nightly export of maintenance data could be mistaken for the current morning's tickets. The downtime record contract in the claude-for-manufacturing plugin guards against this when no connector to a CMMS, the maintenance ticket system, is live. The contract itself stays as it is, and disclosure is the single thing that must change: the record has to be labelled as export-sourced. That label goes in the freshness banner shown by the consuming skill, `daily-production-report`.